`execution_identity` is a read-only attribute of the `anthropic_beta_agent` data source in the Anthropic Terraform provider. It gives the execution principal, meaning the identity under which runs of the Claude Managed Agents agent execute. The attribute is always present. When runs carry no customer-named principal, its value is `{"type": "service_account"}`.

```hcl
output "agent_identity" {
  value = data.anthropic_beta_agent.example.execution_identity
}
```